Sonnet at medium effort was the cheapest rung of the model-and-effort ladder to keep a 10/10 score in the Claude Cookbook cost optimization guide (August 9, 2026). The ladder swept Claude API models and effort levels over a ten-claim insurance eval. This configuration cost about $0.05 per task, or about $500 per 10,000 tasks. The baseline, the guide's Opus model at high effort, cost about $0.15 per task, or about $1,500 per 10,000 tasks.